Fade In/Out, in Anthropic's slack-gif-creator skill for Slack GIFs, makes something gradually appear or disappear. There are two methods. One creates an RGBA image, which has an alpha (opacity) channel, and adjusts that channel. The other blends two images with PIL:

```python
Image.blend(image1, image2, alpha)
```

Alpha goes from 0 to 1 for a fade in and from 1 to 0 for a fade out.